Claude Code and the Claude Agent SDK handle the 400 fallback credit error on the developer's behalf. That error occurs when a Messages API request from a `limited` Claude Managed Agents sandbox (beta, header `managed-agents-2026-04-01`) tries to redeem a fallback credit, and its message includes `cannot be redeemed from a sandbox with restricted network access; retry without it`. After it arrives, both tools retry the request without the credit.